**Designing a table for batch status**

Ravi is building a dashboard for a marketing team that sends bulk jobs to Claude. He needs database columns for whatever a status check returns.

The Claude API's Retrieve a Message Batch endpoint, `GET /v1/messages/batches/{message_batch_id}`, has an example 200 response with ten top-level fields:

```json
{
  "id": "msgbatch_013Zva2CMHLNnXjNJJKqJ2EF",
  "archived_at": "2024-08-20T18:37:24.100435Z",
  "cancel_initiated_at": "2024-08-20T18:37:24.100435Z",
  "created_at": "2024-08-20T18:37:24.100435Z",
  "ended_at": "2024-08-20T18:37:24.100435Z",
  "expires_at": "2024-08-20T18:37:24.100435Z",
  "processing_status": "in_progress",
  "request_counts": {
    "canceled": 10,
    "errored": 30,
    "expired": 10,
    "processing": 100,
    "succeeded": 50
  },
  "results_url": "https://api.anthropic.com/v1/messages/batches/msgbatch_013Zva2CMHLNnXjNJJKqJ2EF/results",
  "type": "message_batch"
}
```

Five of them are timestamps ending in `_at`. Ravi also maps `id`, `processing_status` (here `"in_progress"`), the nested `request_counts`, `results_url` and `type`, which is `"message_batch"`. The endpoint is idempotent, so the dashboard can call it again to refresh a row.